# Why a CA replacement on a Claude Enterprise MCP tunnel begins with a fingerprint

An MCP tunnel in Claude Enterprise trusts up to two certificate authorities (CAs), which appear under **Certificates** on the tunnel's page in **Organization settings > Tunnels** in claude.ai. During a replacement the old and the new CA are both on that list, and one of them is revoked at the end. The SHA-256 fingerprint of the CA certificate tells them apart, so it is recorded before anything changes.

This passage covers installs where you supplied the server certificate yourself. The file to fingerprint is the `ca.crt` of the CA that signed the `tls.crt` now deployed. In the directory that holds that `ca.crt`, run:

```bash
openssl x509 -in ca.crt -noout -fingerprint -sha256 | cut -d= -f2 | tr -d : | tr A-F a-f
```

Each stage of the pipeline has one job. `openssl x509` prints the SHA-256 fingerprint, `cut` keeps what follows the equals sign, the first `tr` deletes the colons, and the second turns the hex digits lowercase. Write the result in your records.

The value is needed again in the final step. Once each install serves a certificate from the new CA, you test the tunnel with a tool call. After that test passes, and not earlier, you ask an Owner (a person with the Owner or Primary Owner role) to revoke the CA whose fingerprint matches the recorded one.

Picking the right entry at the right time matters because revocation has no grace period. Any install that still uses a revoked CA starts failing requests immediately, and the failures last until an Owner adds that CA again or you replace it. If the old CA was already revoked before you began, you skip the revocation step.